**Inputs of `read_page`**

`read_page` in the Claude Messages API's browser toolset takes four inputs, all optional and all allowed to be null: `depth`, `filter`, `ref` and `tab_id`. The `ref` input is the element reference from which a subtree is read, and omitting it reads from the page root. The `tab_id` input picks the tab, defaulting to the active tab when omitted.

```
BrowserReadPageInput
  depth: optional number or null
  filter: optional BrowserReadPageFilter or null
  ref: optional string or null
  tab_id: optional string or null
```